**Our prototype used Claude Mythos Preview with auto-compaction on the Claude API. Can we carry that over to Google-managed Google Cloud or Anthropic-hosted Foundry?**

Not with that model. Claude Mythos Preview is listed for threshold compaction (automatic summarization of older context at a token threshold) on the Claude API, but it is absent from the lists for Claude Models on Google Cloud (Google managed) and Microsoft Foundry (hosted on Anthropic). On those two platforms, the Mythos models that support the feature are Claude Mythos 5.2, Claude Mythos 5.1 and Claude Mythos 5. The Fable family matches those versions: Claude Fable 5.2, Claude Fable 5.1 and Claude Fable 5. All six work through the Messages API, in beta.